Priya administers her company's Anthropic organization and tracks which credentials exist in a spreadsheet she edits by hand. She wants a small Go tool to read and change that information directly.

In the Anthropic Go SDK (anthropic-sdk-go), the beta service `client.Beta.Organization.APIKeys` manages an organization's API keys. It has three methods, and they map onto her needs:

- `List` returns the organization's keys, which can replace the spreadsheet.
- `Get` retrieves one key by its ID.
- `Update` changes one key, also identified by its ID.

Priya should plan the tool around those three operations, because `New` and `Delete` are not among the methods of this service. All three methods sit under `client.Beta` and use the path /v1/organizations/api_keys, with the key's ID appended for `Get` and `Update`.